### Knowing the full size and completeness of a Python Agent SDK search

After `offset` skips entries and `head_limit` caps them, an application may still want the untrimmed total. The Python Agent SDK's `Grep` tool can supply it: content mode uses `totalLines` (Claude Code v2.1.210 or later), and `files_with_matches` mode uses `totalFiles` (Claude Code v2.1.208 or later). A separate concern is a search that ended early and may have missed results. From Claude Code v2.1.317 onward, a True value in `timedOut` signals that case.

```python
def grep_total(output):
    if output.get("timedOut"):
        print("Search stopped early; results may be incomplete")
    if output.get("mode") == "content":
        return output.get("totalLines")
    return output.get("totalFiles")
```